**We're handing an internal investigation to an outside firm. I figured the employment-legal plugin strips legal exposure analysis from all its summaries, so would the firm's briefing be thin too?**

It would not. The limits on legal analysis apply to the HR and Leadership/Board summaries. For the outside counsel briefing, the internal-investigation skill in Anthropic's claude-for-legal employment-legal plugin calls for full context, legal exposure analysis included.

That briefing also covers open evidentiary threads, credibility issues that remain contested, and the documents that would be most significant in litigation. Its purpose is a handoff for litigation or deeper review. It carries the plugin's work-product header, which comes from the `## Outputs` part of the plugin's CLAUDE.md configuration and differs by the user's role.